**Design note: why the firewall stays closed when Claude uses an MCP tunnel**

*Audience: network and infrastructure engineers reviewing a Claude integration.*

**Problem.** Claude works with external systems through servers that speak the Model Context Protocol (MCP). Some of those servers live inside a private network, where Claude has no route to them. An MCP tunnel supplies that route, so the private server becomes usable from Claude Platform or from Claude Enterprise.

**Direction of traffic.** The property that matters most to a network team is where connections begin. With an MCP tunnel, they originate on your side, within your own network. Since the connections are opened from the inside, nobody has to add inbound rules to the firewall for Claude to reach the MCP server.

**Constraints that call for this design.** Two situations point to a tunnel:

1. The MCP server that Claude needs cannot be given a public endpoint.
2. Your network cannot admit inbound traffic from Anthropic's IP addresses.

The first constraint concerns the server and whether it may be exposed at all. The second concerns the perimeter and which outside addresses may send traffic through it. A tunnel fits both, because the server stays private and the firewall's inbound policy needs no new entries.

**Maturity.** Record the release status in the design before committing to it. MCP tunnels are available in Claude Enterprise. On Claude Platform they are in research preview, and you have to request access to that preview.